**Header name for an EFS profile ID**

*Quick one. I have an approved whole-application user profile for Enterprise Frontier Safeguards on Claude Platform. Does its ID go in the request body somewhere?*

It goes in a header. Put the ID in `anthropic-user-profile-id`:

```
anthropic-user-profile-id: YOUR_USER_PROFILE_ID
```

Two rules come with it. Every request carries the header, not just the first one in a conversation, and the requests go through the workspace that has Enterprise Frontier Safeguards (EFS) turned on. Because this one user profile covers your whole application, the value stays the same no matter which customer triggered the call. Use the profile only with the key and bucket that you hold.